**`shared.t1` through `tN`**

In the `differentiation.json` file of the `k12-lesson-differentiation` skill, part of Anthropic's GitHub repository anthropics/k12-teacher-skills, the keys `shared.t1` through `tN` hold a science lesson's investigation and CER (Claim, Evidence, Reasoning) tasks. These are the tasks shared by all tiers, and each key holds one task. Every task is faceted into two parts:

```
{teacher: "the difficulty and what to watch for, as a plain sentence", student: <the task>}
```

The `teacher` part is one plain sentence about difficulty and look-fors, and the `student` part is the task itself.